**Our requests still send a web search tool version from before `web_search_20260209`. Does that get us the free code execution I keep hearing about?**

It doesn't. On the Claude API, the waiver depends on the version of the web tool. Code execution, the tool that lets Claude run Bash commands and edit files in Anthropic's sandbox, adds no charge beyond standard input and output tokens when the request includes `web_search_20260209` or `web_fetch_20260209`, or a later version of either one. One of the two is enough. The waiver covers code that Claude runs directly and the code behind dynamic filtering, where Claude filters web results before they reach the context window. A request without a qualifying web tool is billed for code execution by execution time, so update the tool version to qualify.